**Ten to twenty materials: thresholds in the law-student plugin**

Between 10 and 20 items is the number of study materials that Anthropic's claude-for-legal law-student plugin aims to collect at setup. Two thresholds sit below that range. With under 10, the skills still work but produce thinner outputs. With 3 or fewer, the student is strongly cautioned that the skills will stay generic until further material arrives. In both cases the `/law-student:cold-start-interview` skill uses the label LIMITED DATA for the student's practice profile.